`session.updated` and `session.outcome_evaluation_ended` report different kinds of activity in a Claude Managed Agents session (webhooks in beta). `session.updated` means the session's properties changed, for instance its name or its configuration. `session.outcome_evaluation_ended` means outcome evaluation completed for a single iteration. Both events return only a `type` and an `id`, so fetch the object with a `GET` call for details.